**I assumed that changing an organization plugin through the Anthropic API would be a PATCH or PUT. What do the TypeScript SDK's create, get and edit calls really send?**

Updating is a POST. The beta resource `client.beta.organization.plugins` in the Anthropic TypeScript SDK offers these three methods for working with a single plugin:

```ts
client.beta.organization.plugins.create({ ...params })
client.beta.organization.plugins.retrieve(pluginID, { ...params })
client.beta.organization.plugins.update(pluginID, { ...params })
```

`create` sends POST /v1/organizations/plugins and needs no plugin ID. `retrieve` sends GET /v1/organizations/plugins/{plugin_id}, and `update` sends POST /v1/organizations/plugins/{plugin_id}. All three return the same type, a `BetaPlugin`, so code that handles the result of one can handle the result of the others.